A museum audio-guide team is reorganizing dozens of workspace memberships with a migration utility that has one credential field, labeled for an API key. Its Admin API calls to `POST /v1/organizations/workspaces/{workspace_id}/members` are refused, and the admin wants to know where to allow them for the length of the migration.

Adding a workspace member is a sensitive action, meaning API keys can't do it by default. The switch is in the Claude Console: an admin opens the Security page at platform.claude.com/settings/security and turns on **Allow API keys to perform sensitive actions**. A tool that can't send an access token is one of the cases that the setting exists for.

While it is on, someone who finds a leaked key can change access as well. When the migration is finished and nothing else needs the setting, the admin should turn it off on the same page.